Gareth organizes virtual training workshops and wants an unattended server program that can manage small-group rooms, post chat messages and handle recording. He asks his developer whether one Zoom library covers all of it.

The meeting-sdk/linux skill in the partner-built Zoom plugin (GitHub repository anthropics/knowledge-work-plugins) lists key features of the Zoom Meeting SDK for Linux that match his list:

- Headless operation with no GUI, for Docker and server deployments
- A GLib event loop for async callback handling
- Pre-built Dockerfiles for CentOS and Ubuntu
- PulseAudio virtual devices for audio in headless environments
- Programmatic breakout room management
- Sending and receiving in-meeting chat
- Local, cloud and raw recording control

Breakout room management covers the small groups, chat covers the messages, and recording control covers the recordings. Headless operation and the Dockerfiles let the developer deploy the bot on a server.